**If Offline access gets disabled while someone is halfway through signing in with Claude, what happens to their authorization code?**

The code exchange is refused with `unauthorized_client` when **Offline access** was turned off after the person approved a request that included `offline_access`. This refusal doesn't use up the code. Turn **Offline access** back on from the app's **Permissions** tab, then send the same code again before it expires.

That recovery applies only to this one cause. If a code exchange returns `unauthorized_client` for any other reason, contact your Anthropic account team. So check the setting first: if it was on the whole time, you're in the second case. Signing in with Claude is in beta, so error behavior like this can change.